**`ant` CLI cautions for grant credentials**

`ant beta:vaults:credentials create` adds a `wag` credential for workload authorization grants (beta) in self-hosted Claude Managed Agents, and two of its flags need care.

```bash
ant beta:vaults:credentials create \
  --vault-id vlt_011CZkZDLs7fYzm3hXhGLUvx \
  --display-name Tickets \
  --beta managed-agents-2026-04-01,self-hosted-2026-12-01 \
  --auth '{type: wag, mcp_server_url: "https://mcp.example.com/tickets", scope: "tickets:read"}'
```

Setting `--beta` discards the default beta, so both names appear. `--auth` is used because certain `ant` releases silently drop `scope` when it arrives on standard input. Among the requests for giving an agent access, this is the only one needing `self-hosted-2026-12-01`.